**Our Enterprise Frontier Safeguards data goes to a Google Cloud Storage bucket, and we'd like to move to a fresh one. Can I go ahead and create it, or is there something to do first?**

Speak with your Anthropic account team before you move. For customer-owned storage on Google Cloud Storage with Enterprise Frontier Safeguards (EFS, in beta), Anthropic limits the number of buckets, and that limit is why the conversation comes ahead of a move to a new bucket.

The same advice covers a team that currently uses Amazon S3 and wants to switch to a Google Cloud Storage bucket: talk to the account team, because of the same bucket limit.